Millions of students globally is the reach that gives the Foldscope a VERY HIGH score on the "people" axis, while its functional microscopy earns MEDIUM on the "good" axis. These two axes form a custom metric for judging an invention. The Foldscope serves as the invention case among the practical examples in the Optimization Function Selection skill, which helps scientists pick evaluation criteria and belongs to the bio-research plugin in Anthropic's knowledge-work-plugins GitHub repository.